Fixing a bug in one copy of duplicated hand-written logic means fixing every other copy within that pull request; such duplicates arise, for instance, from the several ways of sending one request. Moving the logic into an internal helper is preferred over maintaining parallel copies. A value described as immutable must not be alterable through a reference given to the caller, and a request-making helper is attached to its own resource. All of these are library design rules in the `anthropic-sdk-rust` contributor guide, `CLAUDE.md`.